Olu keeps his app running all day in his own terminal, where it serves `https://app.localhost:3000`. He doesn't want a second copy started, and he doesn't want to give up control of the process just to see the app next to Claude.

The Claude Desktop Code tab can preview a server that is already running. In `.claude/launch.json`, the file that configures preview servers, Olu writes an entry with a `url` and no command:

```json
{
  "version": "0.0.1",
  "configurations": [
    {
      "name": "my-app",
      "url": "https://app.localhost:3000"
    }
  ]
}
```

Because the entry has no command to run, Claude attaches the preview to Olu's running server and doesn't launch one of its own.